# Quick start: your first message thread, from version check to second reply

Message threads (beta) let the Claude Messages API hold a conversation for a short while, so follow-up requests carry only new messages. The SDK thread helper manages them.

**Step 1: check your SDK.** You need at least Python `anthropic` 2.2.0, TypeScript `@anthropic-ai/sdk` 1.2.0, Ruby 2.2.0, PHP 1.2.0, Java 3.2.0, C# `Anthropic` 13.2.0 or Go `github.com/anthropics/anthropic-sdk-go/v2` v2.2.0. Below those releases there is no helper, no `thread` request parameter and no `thread` option on the tool runner.

**Step 2: build the helper in Python.** Nothing is sent yet.

```python
import anthropic

client = anthropic.Anthropic()
thread = client.beta.messages.thread(
    model="claude-opus-5-6",
    max_tokens=16000,
    cache_control={"type": "ephemeral"},  # optional: caches each turn
    system="You help plan vegetable gardens.",
    unsupported_request_behavior="continue_unthreaded",
)
```

**Step 3: send two turns.** The first creates the thread; the second continues it.

```python
thread.send({"role": "user", "content": "My plot gets morning sun."})
reply = thread.send({"role": "user", "content": "What should I plant first?"})

for block in reply.content:
    if block.type == "text":
        print(block.text)
```

**Step 4: understand the last option.** Threads are not accepted everywhere. An organization with HIPAA readiness enabled is one case where the API can refuse them. `"continue_unthreaded"` tells the helper to send without `thread` when that happens.

**Working in TypeScript instead?** Call `client.beta.messages.thread({...})` and rename just the helper option, to camelCase `unsupportedRequestBehavior: "continue_unthreaded"`. API fields like `max_tokens` and `cache_control` keep their underscores. A turn looks like this:

```typescript
await thread.send({ role: "user", content: "My plot gets morning sun." });
```